A backend engineer named Dmitri has been handed the job of building an admin screen for his team's inventory service. He has just added a design plugin from Anthropic's marketplace for Claude Code and wonders whether he must remember to switch it on each time he asks for interface code.

For the Frontend Design plugin (`frontend-design`, in the `claude-plugins-official` repository), the README gives a short answer: "Claude automatically uses this skill for frontend work." The skill is the frontend design capability that the plugin supplies. By that account, Dmitri's part is to describe the admin screen he needs in ordinary language, and Claude brings in the skill because the request is frontend work. The README's own usage examples follow this pattern. They are plain requests such as "Design a settings panel with dark mode", and none of them mentions the plugin by name.